# What List Memories returns

A memory store holds memories, and a memory is a text document at a path inside that store. The beta Claude API endpoint that lists them is List Memories, `GET /v1/memory_stores/{memory_store_id}/memories`. One call covers one store, named by the `memory_store_id` path parameter, an ID in the form `memstore_...`.

The response's `data` array holds one page of results in a stable order that the server defines. Two kinds of item can appear in it.

The first kind is the memory itself, schema `BetaManagedAgentsMemory`, marked `type: "memory"`:

```json
{
  "id": "mem_011CZkZ9X2dpNyB6YbtxvB6e",
  "content_sha256": "ba7936d94c84d948a2232088f78228f175df6a8353b2d5bc9228eee5794a0024",
  "content_size_bytes": 28,
  "created_at": "2026-03-15T10:00:00Z",
  "memory_store_id": "memstore_01Wf3kQ8tZxB2mVr7HcJ4aNd",
  "memory_version_id": "memver_011CZkZBJq5dWxk9fVLNcPht",
  "path": "/preferences/formatting.md",
  "type": "memory",
  "updated_at": "2026-03-15T10:00:00Z",
  "content": null
}
```

The `id` is the handle for later work. Retrieving, updating and deleting a memory all take its ID, and that ID stays the same when the memory's path changes.

The second kind appears when the request sets the `depth` query parameter, which controls how far down the listing goes. A `memory_prefix` item, schema `BetaManagedAgentsMemoryPrefix`, is a directory marker returned in place of the memories below the requested depth. It stands for one or more memories whose paths start with its `path`. The marker is not a stored object and has no ID, yet it takes up one of the page's slots under the `limit` parameter.

Code that reads `data` should check `type` first, since only `memory` items carry an `id`.